Some calls to Claude from Ravi's chat backend take much longer than others. He suspects retries, yet his terminal shows nothing from the client library. That silence is expected. Anthropic's Rust SDK, the `anthropic` crate (public beta), logs through `tracing` and prints nothing until the program adds a subscriber (the component that collects `tracing` events) or a `log` logger.

Once he installs one, the target to watch is `anthropic::http`. It logs retries at the `info` level, which answers his question directly. At the `debug` level it also logs each request and response with its headers. Request header values are redacted, except for a few safe ones. That redaction applies only to the crate's own log targets, so the logs of other crates can still show credentials.